To begin API integration work from the terminal, a developer installs one npm package and then runs a one-word command in the project:

```
npm install -g @anthropic-ai/claude-code
claude
```

The first line performs the installation, and the second is run from within the project to launch the tool. These are the setup commands for Claude Code as Anthropic gave them in "How to integrate APIs seamlessly," dated October 27, 2025.